**Q: I keep seeing "GBD" on the IHME connector page in the Claude marketplace, and I'm new to public health data. What kind of study is that supposed to be?**

GBD stands for Global Burden of Disease, a study by the Institute for Health Metrics and Evaluation (IHME). The listing for the IHME GBD connector calls it "the largest and most comprehensive effort to quantify health loss across places and over time." That wording is the listing's own characterization of the study. It names two dimensions, place and time, and the connector lets you ask Claude along both, for instance about the top causes of death in Nigeria or about how life expectancy in China has changed over time.